The tool call history in the MCP Inspector lists the calls a developer has made against an MCP (Model Context Protocol) server. Version 1 of the inspector places it on the left side. With the history in view, it is easy to track which tests have already been run and to repeat earlier operations. The inspector is the browser-based testing tool built into the Python MCP SDK.